**Q: What should we look at before approving an MCP server for Claude Code?**

Anthropic's guide "Scaling agentic coding across your organization" advises a thorough security assessment before any approval. An MCP (Model Context Protocol) server adds context and functionality to Claude Code, but the guide notes that not all such integrations meet enterprise security standards. It names four areas to evaluate: data handling, API security, access controls, and vendor security posture. The guide also recommends creating a standardized evaluation rubric that covers code access, data transmission, and third-party dependencies. It calls this a security-first evaluation process.